A music festival runs two Claude API services: a lineup chatbot that requests identity tokens from the company's provider itself, and a vendor-email sorter that reads one from a mounted file. Both are being rejected for sending a token that was already used, and the developer hopes that one patch covers both.

In Workload Identity Federation, JWTs with a `jti` claim are single-use by default, and a repeat fails with `jti_reused`. The remedy depends on where the token comes from. The chatbot fetches its own tokens, so it mints a fresh JWT for each exchange instead of reusing a cached one. The sorter uses `ANTHROPIC_IDENTITY_TOKEN_FILE`, which the Anthropic SDK rereads on every exchange, so the file must hold a new token before each refresh. Rotating it well within the minted Anthropic token's lifetime keeps the file ahead of the refresh schedule.